**Handling a 402 or another Claude API status without its own class**

A billing problem makes the Claude API return 402, a status with no dedicated error class in Anthropic's Java, PHP and Ruby SDKs. The approach is to catch the general class and compare the status yourself. Ruby uses `APIStatusError` with `status`, PHP uses `APIStatusException` with `status`, and Java uses `AnthropicServiceException` with `statusCode()`. Rust identifies statuses through `ApiErrorKind` variants; where a status has none, compare `error.status()`.

```ruby
begin
  # call the Claude API
rescue Anthropic::Errors::APIStatusError => e
  puts "check payment details" if e.status == 402
end
```